Contacting Anthropic's public sector team is how an agency joins an early access program that Anthropic announced on September 30, 2026. The program covered two products, delivered in the environment that Claude for Government uses and under the administrative controls that it applies. Those two products were the Claude Code command-line interface (CLI) and Claude for Microsoft 365.